**Since `claude-mythos-5-2` appears among the models on Google Cloud, my subscription covers it automatically, right?**

Being listed doesn't guarantee access. On Claude Models on Google Cloud (Anthropic managed), all three Claude Mythos models have limited availability: Claude Mythos 5.2 (`claude-mythos-5-2`), Claude Mythos 5.1 (`claude-mythos-5-1`) and Claude Mythos 5 (`claude-mythos-5`).

What counts is whether your Anthropic organization, the one created for your Google Cloud project during setup, has access to the model. If it doesn't, the request returns a 404 `not_found_error`. That response isn't specific to Mythos: any model outside your organization's access produces it. A missing IAM permission looks different, since Google Cloud answers that with an HTTP 403 error.